One list of blocked Microsoft Purview labels serves the Microsoft 365 connector as well as Claude for Excel, PowerPoint, Word, and Outlook, so there is no second list to maintain for the add-ins. The labels are picked in Claude Organization settings, along with connecting the Microsoft Entra tenant, and the roles that do this work are Owner and Primary Owner. These steps make up the setup of sensitivity label blocking, which is available on Enterprise plans.